Solar installers message a field-guide app from the job site, climb onto the roof, and come back twenty minutes later with the next question. A quick model answers and leans on a smarter one for layout decisions. The developer wants the smarter model's cached prompt to outlast those gaps.

The app uses the Claude API's advisor tool (beta), in which an executor model consults an advisor model. Its optional `caching` field has the same shape as a cache breakpoint, for example `"caching": {"type": "ephemeral", "ttl": "5m"}`. The `ttl`, or cache entry lifetime, accepts two values, `"5m"` and `"1h"`, and defaults to `"5m"`. A twenty-minute pause calls for the longer one:

```json
{
  "type": "advisor_20260301",
  "name": "advisor",
  "model": "claude-opus-5-5",
  "caching": {"type": "ephemeral", "ttl": "1h"}
}
```

Leaving out `ttl` gives five minutes, while leaving out `caching` altogether means that the advisor's prompt is not cached.